To make pictures from a Claude Code mod's `Image` element show inside tmux (Claude Code v2.1.310 or later, tmux 3.3 or later), a user turns on passthrough and focus events from the shell, then detaches, reattaches, and restarts Claude Code. Attaching tmux from a different terminal later calls for restarting Claude Code once more. So that the settings survive a tmux server restart, both lines also go in `~/.tmux.conf`. The commands are:

```bash
tmux set -g allow-passthrough on
tmux set -g focus-events on
```